A request that lists an organization's members through the Claude Compliance API has two defined headers, and only one of them is marked optional. A call can leave out the optional one and send the compliance API key as a Bearer token in `Authorization`, alongside a version string such as `2026-10-21`. On the List organization users endpoint, the version string goes in `anthropic-version`, and the optional string header is `x-api-key`.